**Registering the same bucket twice**

An organization that has registered a bucket as External Storage in the Claude API, and has not deleted that registration, can't register the bucket a second time. A repeated call to the beta endpoint `POST /v1/organizations/external_storage` (with `anthropic-beta: efs-2026-10-01`) for that bucket comes back with HTTP 409. Listing the organization's External Storage turns up the existing registration. In the response body, `error.details.error_code` holds `storage_already_registered`.